**I heard the outreach-composer skill gives follow-ups the tightest word limit. Is that so, and what are the other limits?**

That's correct. The Slop Test, a reference file of the outreach-composer skill in Anthropic's small-business plugin, sets a word ceiling for each of four message types, and the follow-up has the lowest at 60 words. A post-meeting message may run to 100 words. A cold first touch is capped at 120 words. The most room goes to a warm or referral message, which can reach 150 words. These figures are ceilings, and Claude is told to check drafts against the test before showing them to the business owner.